A trip-research agent compares dozens of rail itineraries per request, and its developer wrote a crude counter to keep each job within an allowance. Task budgets are the Claude Platform feature to consider instead. They are in beta and are enabled with the beta header `task-budgets-2026-03-13`.

Availability decides whether the counter can go. Task budgets work on the Claude API, Claude Platform on AWS, Vertex AI and Microsoft Foundry. Amazon Bedrock doesn't support them.

The two AWS-related names are easy to confuse. Claude Platform on AWS, which Anthropic operates, has the beta, while Amazon Bedrock lacks it. If the trip agent runs on Bedrock, the developer can keep the counter or move those calls to one of the four supporting platforms and send the header.